A consultant setting up Claude for a client's print shop wants to know which tasks fall under the limits on personal details, and whether a marketing or sales task escapes them. In Anthropic's small-business plugin, the shared personal-data file, small-business/shared/personal-data.md, names the skills that its rules govern first: `payroll-prep`, `plan-payroll`, `hiring-screener`, `tax-season-organizer`, `ap-processor`, `ticket-deflector` and `month-end-prep`. That list does not exempt the rest. Every other skill in the plugin applies the rules the moment a connector, a link to one of the business's tools, returns one of the listed personal fields, such as a date of birth or a full card number. A sales or marketing skill therefore follows the same rules as soon as such a field comes back.